Catching regressions, detecting drift and controlling costs are the three aims that Datadog names for teams operating AI agents in production. The method it offers is to trace each step of a workflow while watching errors, token usage, latency and the quality of outputs. These functions are part of Datadog Agent Observability, whose Claude Marketplace listing groups them under the heading "Operate agents confidently in production".